**Can Claude follow links from a page it already read in Cowork?**

*After Claude fetched a page, it opened some of the links on it right away but asked me about others. What's the rule?*

The rule is same site only. In **Manual** mode of a Cowork task on your computer, Claude fetches links found on a page it already fetched without asking, but only links to the same site as the address it fetched. A link from that page to a different site isn't covered by this rule.

Redirects are the exception. If the fetched address redirected to another site, none of the links on the resulting page qualify for fetching without asking. This is the behavior of the latest version of Claude Desktop. Earlier versions and tasks that run in the cloud can differ.